**Q: A coworker told me I have to install the Claude Code command-line tool first, or the VS Code extension's chat won't work. Is that right?**

No. The Claude Code extension for VS Code ships with its own copy of Claude Code, and the chat panel, the pane beside your files where you talk to Claude, runs on that copy. You don't need a separate install of the Claude Code CLI to start chatting there. Once the extension is installed, the one step left is signing in. If the chat panel shows a sign-in screen, click **Claude.ai subscription** for a Claude plan, or **Anthropic Console** if you pay for API usage, and finish signing in from your browser.